His evening flight cancelled, a wedding photographer named Tobias is stuck at the terminal and needs a bed close by within hours. His sister, meanwhile, is slowly planning a restful break for next month. Each wonders whether the same hotel helper in Claude suits such different timelines.

DirectBooker's listing in the Claude marketplace describes the plugin as spanning both ends. In its words, it helps plan trips "from a last-minute airport room tonight to a resort or wellness retreat booked weeks ahead." Tobias's case is the first example and his sister's is the second. The listing also says the plugin shows real-time rates and availability for every property, which bears on a same-night search as well as on dates weeks out. Whichever trip it is, the traveler adds DirectBooker to Claude and makes the reservation with the hotel on its official website.